Seeing which apps and actions are enabled on Zapier's MCP server is done with `inspect_zapier_actions`, even where Zapier's own tool descriptions point elsewhere. Those descriptions occasionally refer to a tool that has ceased to exist, according to `use-zapier.md` in the build-connector skill of Anthropic's Small Business plugin. The outdated name is `list_enabled_zapier_actions`.